Refresh token rotation is how Zoom OAuth treats refresh tokens, as described by the zoom-oauth skill in the partner-built Zoom plugin (anthropics/knowledge-work-plugins). Every refresh returns a new refresh token, and the old one becomes invalid. An app must therefore save the new token each time. If it fails to, the skill says, the result is error 4735, meaning the refresh token is invalid. The skill's `examples/token-refresh.md` page covers the pattern.